Mei wrote a script that checks her company's monitoring endpoint and marks it healthy whenever the HTTP status is 200. It reported success even while the collector was rejecting everything.

Her script calls the Claude API's beta Test a Telemetry Destination endpoint, which sends one test span to a registered OpenTelemetry destination:

```
POST /v1/organizations/telemetry_destinations/{destination_id}/test
```

That endpoint responds with 200 whether or not the destination itself answered with a 2xx status, so the HTTP code alone cannot tell her the outcome. The outcome sits in the response's `result`. Its type is either `success` or `failure`, and a `failure` carries the reason in `error`. Mei's fix is to read the type of `result` and, on `failure`, log what `error` says.